A software consultancy builds an internal dashboard about its Claude prompt screening. The developer wants to show who was refused, when settings changed, and which scanner log entry explains each refusal. So far she lines entries up by timestamp, which breaks under load.

Inference hooks, the Claude Enterprise feature that holds requests for an allow or deny verdict from your AI security server, write an audit trail to the organization's Activity Feed. It covers four kinds of events:

* configuration changes
* denials
* circuit breaker trips, where sustained server failures stop enforcement
* requests that proceeded uninspected because no verdict could be obtained (recorded only with **Enforce verdicts** on and **Mode** set to **Allow the request**)

Denial records carry identifiers for joining each denial to the matching record in your own system, so she can replace timestamp matching with that join.